**Q: So the two presentation skills in Anthropic's Investment Banking Plugin split the work, with one profiling companies and the other filling in deck templates. Is that accurate?**

That is accurate. The Presentations category of the Investment Banking Plugin, in Anthropic's anthropics/financial-services repository, holds two skills with different jobs.

The strip-profile skill creates information-dense company profiles for pitch books. The pitch-deck skill populates pitch deck templates with data.

If you need a compact, detailed profile of a company to place in a pitch book, strip-profile is the relevant skill. When you already have a pitch deck template and want data put into it, pitch-deck is the one that does that.